**Q: I run most of my ads on Google, and I assumed the ad-manager skill in Anthropic's Small Business plugin would just plug straight into my Google Ads account the way it does for TikTok. Is that how it works?**

No. Google Ads has no native connector in the ad-manager skill. It is reached through a Zapier connection built with `build-connector`, and the skill has Claude offer that once, when the owner runs ads on Google. What Claude can pull that way is limited to whatever the connected Zapier actions expose. If you have no such connection, a CSV export from Google Ads still works. The native connected path in the skill belongs to TikTok Ads, through the TikTok MCP.